**Q: A coworker told me Claude Cowork is desktop-only. Is that right? I'd like to use it from my phone or a browser.**

That's not right, although availability depends on your plan and platform.

On desktop, every paid plan includes Claude Cowork: Pro, Max, Ultra, Team, and Enterprise.

On web and mobile, the breakdown is:

- Pro, Max, and Ultra plans have Cowork.
- Team plans have it too, but in beta.
- Enterprise plans get it only when an owner enables it.

So a Pro, Max, Ultra, or Team user can open Cowork in a browser or on a phone. An Enterprise user who can't find it on web or mobile should check with an owner about whether it has been enabled.